Claude Fable 5.1, Claude Opus 5.5, and Claude Sonnet 5.5 were the models in Anthropic's Messages API comparison of mid-conversation changes. The cached conversation held about 100,000 tokens, including the model's first reply with its thinking. A system prompt edit cost up to $1.26 USD, about 25 to 50 times the same text sent as a mid-conversation system message. A top-level effort change cost up to $1.02 USD, 20 to 40 times an effort change made in a message (per-message effort, beta). Either in-message form cost at most $0.026 USD.